https://claude.ai/admin-settings/tunnels is the address of **Organization settings > Tunnels**, where an Owner or Primary Owner in Claude Enterprise opens an MCP tunnel's page. That page reveals a research preview tunnel through a **Beta** badge, **Beta token**, or the absence of a **Connect tokens** section. Troubleshooting steps cover such a tunnel only on release 3.0.0 or later. On an earlier release, follow the upgrade from research preview or contact your Anthropic account team.